The `Status` field in a Model Context Protocol (MCP) SEP's markdown file is the sponsor's responsibility under SEP-1850, accepted on 2025-11-28. The sponsor, a Core Maintainer or Maintainer championing the proposal, manages status transitions in three ways: by keeping that field accurate, by applying matching PR labels so that they stay in sync with the file's status, and by communicating each status change through PR comments.